**Resolving `This organization already has an active connection`**

`This organization already has an active connection` begins the `error_description` of `user_profile_already_linked` in Claude Platform OAuth linked billing (beta). Look on the User profiles page (platform.claude.com/customers/user-profiles) for another profile of this customer that shows as **Linked**. If one exists, bill the customer through it, or unlink it and send the customer to approve again with the refused profile. If none of their profiles is linked, the person might have selected an organization belonging to another of your customers. Have them approve again and check which organization they select.